Under the Model Context Protocol (MCP) extensions mechanism, SEP-2133, an implementation has to act as though an extension is absent whenever it has not been provided. Moving Roots, Sampling and Logging into extensions would have meant adding that behavior to SDKs that already existed, and doing so over several protocol versions was considered complex and prone to error. For that reason SEP-2577, created on 2026-04-14, chose to deprecate the three features instead.